Nothing in a landscaping company's estimate-email drafter changed except the model, from Opus 4.8 to Claude Opus 5, yet responses from the Claude API now involve reasoning that the developer never requested. The meaning of an omitted `thinking` parameter differs by model. Opus 4.7 and Opus 4.8 treat the omission as no thinking. Claude Opus 5 has thinking on by default, so leaving the parameter out runs adaptive thinking, exactly as `{"type": "adaptive"}` would.

To restore the old behavior on Claude Opus 5, the drafter must opt out explicitly. In the Python SDK, these arguments go into `client.messages.create(...)`:

```python
thinking={"type": "disabled"},
output_config={"effort": "high"},
```

The pairing matters. Claude Opus 5 accepts `{"type": "disabled"}` only when effort is `high` or lower, and combining it with `xhigh` or `max` returns a 400.